Two kinds of documents feed a community theatre's production assistant: a permanent stage handbook and rehearsal call sheets that lapse. The admin screen should label each upload "keeps" or "ends on" with a date.

The `expiresAt` property of a Files API file on Claude Platform gives the distinction. In the Anthropic PHP SDK, version 0.43.0 or later, calling `$client->files` with no beta header yields `null` in `expiresAt` when the file has no expiry.

```php
use Anthropic\Core\FileParam;

$file = $client->files->upload(
    file: FileParam::fromString($content, 'handbook.txt', contentType: 'text/plain'),
);
echo $file->expiresAt === null ? 'keeps' : $file->expiresAt->format(DATE_ATOM);
```

Older code behaves differently. A request that still sends the `files-api-2025-04-14` beta header gets the field back only when an expiry was set, so the field is missing for the handbook. The Files API is out of beta, and the theatre's code should use the call without the header.